Viktor, a backend developer, sees fewer models than a teammate does, and his effort setting won't go as high. In the terminal he tries to switch by name:

```
/model <disabled-model>
```

The Claude Code CLI returns an error.

All three symptoms match role-based model access on Claude Enterprise, where custom roles determine which models a member can use. Disabled models don't appear in the model picker, the effort menu stops at the role's cap, and `/model` with a disabled model's name returns an error in the Claude Code CLI.

A missing model has two possible causes. Either none of Viktor's custom roles grants it, or it is disabled for the organization in Organization settings > Models, which affects everyone, including Owners and Admins. Because his teammate still sees the model, the role is what he should ask an administrator about.